`st.session_state.messages` is the conversation history in the Python Streamlit app of Anthropic's Claude customer support example. When the list does not exist yet, the app creates it with two entries: a user turn carrying `TASK_SPECIFIC_INSTRUCTIONS` (the task instructions imported from the app's `config` module) and an assistant turn reading "Understood". The whole session state then goes to `ChatBot`, the class that wraps the Anthropic SDK.

```python
if "messages" not in st.session_state:
    st.session_state.messages = [
        {"role": "user", "content": TASK_SPECIFIC_INSTRUCTIONS},
        {"role": "assistant", "content": "Understood"},
    ]

chatbot = ChatBot(st.session_state)
```